A strategy analyst at a logistics company has been asked to brief her leadership team on what other organizations expect from AI agents in the coming year and what tends to get in the way. She wants survey figures she can compare by company size.

Chapter 04 of the 2026 State of AI Agents Report, a guide on claude.com, addresses this. Titled "The path forward," it is about driving AI agent adoption in 2026. It covers four topics: how optimistic leaders are, the barriers to adoption, how employees' time shifts after agents are deployed, and plans for more complex agents. Each survey chart breaks results out for Startups & SMBs (small and mid-sized businesses), Mid-Market and Enterprises, with a total column, so she can read the column that matches her company. Each topic also has a trend summary and a "Why this matters" discussion.